Under the name Claude Mythos 5.1 (model ID `claude-mythos-5-1`), Anthropic offers Claude Fable 5.1 to a restricted audience. The two names refer to the same model, with identical specifications and identical pricing, including $10 per million input tokens and $50 per million output tokens. What sets Mythos 5.1 apart is eligibility: only organizations verified through one of Anthropic's verification programs may use it. The Cyber Verification Program is one such program. An organization requests access by applying to whichever program covers its use case.